**Confluence whiteboard endpoints (`/api/v2/whiteboards`)**

`POST /api/v2/whiteboards` creates a whiteboard in Confluence Cloud, according to the Confluence API reference in the confluence plugin of Anthropic's claude-tag-plugins repository. Its body carries `spaceId`, `title` and `parentId`. `GET` and `DELETE` on `/api/v2/whiteboards/{id}` fetch or remove one whiteboard, and four sub-paths report its place in the tree and its permissions. No body-format parameter exists here, since whiteboard content isn't readable via REST.

```
POST       /api/v2/whiteboards        {"spaceId","title","parentId"}
GET/DELETE /api/v2/whiteboards/{id}
GET        /api/v2/whiteboards/{id}/direct-children
GET        /api/v2/whiteboards/{id}/descendants
GET        /api/v2/whiteboards/{id}/ancestors
GET        /api/v2/whiteboards/{id}/operations
```